Jam's MCP, as it appears in the Claude Marketplace listing for Jam, provides six tools. Jam is listed there for recording the screen and collecting automatic context for issues. The tools are named as follows, in the order that the listing gives them:

- `getDetails`
- `getConsoleLogs`
- `getNetworkRequests`
- `getScreenshot`
- `getUserEvents`
- `analyzeVideo`